OpenTelemetry logging for Cowork, like Claude Code monitoring, is a streaming feature. As activity occurs, it emits telemetry for each event, including token, cost, and host metadata. The destination is a collector, the service that receives the stream, and running that collector is your job. This push model contrasts with Anthropic's Compliance API, which you call on request to get retained per-session transcripts from Anthropic.